A backend developer named Tobias writes his services in Go and wants his MCP (Model Context Protocol) server to hand agents folders of step-by-step instructions. Before designing his own handlers, he would like to read code in which someone has already done this in an official SDK. The feature he needs is the MCP Skills Extension, defined in SEP-2640 (created 2026-04-23), which serves Agent Skills, directories containing at least a `SKILL.md`, as MCP resources. SEP-2640 lists reference implementations in three official SDKs, each as a pull request: python-sdk#3485 for Python, csharp-sdk#1856 for C#, and go-sdk#1238 for Go. Tobias should open go-sdk#1238, and a colleague on .NET would start from csharp-sdk#1856. The list reflects the SEP as accepted, since later protocol changes are not reflected in a Final SEP.